**Q: New to plugins here. To pay for a LetsFG booking, do I type my card number into the conversation with Claude?**

No, the card number does not go into the chat. According to the LetsFG listing in the Claude marketplace, payment runs on letsfg.co, which is outside the conversation. The listing adds that neither Claude nor LetsFG sees your card details. The chat is where you ask Claude for flights or hotels through the LetsFG plugin, while paying happens separately on the letsfg.co site. LetsFG also says the card is charged only after the booking is confirmed.